**Q: Our team lives in Excel and Word. My understanding is that the rebalance review only makes those versions if we request them. Have I got that right?**

A: You have. At its close, the portfolio-rebalance-review skill in Anthropic's Claude for Financial Advisors plugin asks whether the advisor wants the draft plan exported to Excel and/or the rationale memo converted to Word/PDF. An analysis-only pass writes neither, so there the offer is the drift analysis converted to Word/PDF. None of these formats is created unless the advisor asks. Before generating an export, Claude confirms what it should cover: this review only, or everything in the session. It asks once, and only where there is real ambiguity.